Over the years, the shared HTTP client of a note-taking app has collected opt-in flags that nobody dares to delete. Some date from its Claude Opus 4.1 features and others from Claude Opus 4.5. The move to Claude Fable 5.2 is the time to clear them.

These flags are beta headers. Code coming from Claude Opus 4.5 or earlier removes three:

* `effort-2025-11-24`
* `interleaved-thinking-2025-05-14`
* `fine-grained-tool-streaming-2025-05-14`

The third has a follow-up step: fine-grained streaming gets turned on for each user-defined tool that needs it, such as the app's tool for writing long notes.

Code coming from Claude Opus 4.1 or earlier removes two more, on top of those three:

* `token-efficient-tools-2025-02-19`
* `output-128k-2025-02-19`

Any context-window beta header also goes, for Claude Opus 4.7 or earlier.